**What to do with an unsigned request**

A request that reaches your AI security server, the HTTPS verdict service for Inference hooks in a Claude Enterprise organization, without a signature should normally be refused. Even the connection test arrives signed. Unsigned traffic is expected in one situation only, where the organization turned the feature on before a secret was mandatory and its administrator has not yet generated one. Such a server tolerates unsigned requests until the administrator confirms the secret is in place, then starts refusing them. For everyone else, Inference hooks cannot be enabled without a signing secret.